A live preview in Claude Managed Agents (beta) can turn out shorter than the final message, because `event_delta` events might be shed under load. The part that was shown still agrees with the start of the final text, provided the client concatenated fragments in arrival order and kept them keyed by `(event_id, index)`. For the full wording of a content block, the client reads the buffered event's `content[index].text`, of which the preview is a guaranteed prefix.